**Features of Anthropic Java SDK 2.0.0**

Anthropic Java SDK 2.0.0 came out on 2025-05-22. On the API side it added the Claude 4 models, the Files API, the code execution tool and the MCP (Model Context Protocol) connector. On the client side it allowed some params to be provided positionally. The same release carried breaking changes to class names and pagination, so upgrading from 1.x for these features can require code changes.